"Customer without EFS" describes a platform's end customer in either of two positions: not eligible for Enterprise Frontier Safeguards (EFS), or receiving neither EFS nor zero data retention (ZDR) from the platform. Such a customer still has a user profile on Claude Platform, which the platform creates if none exists and leaves without the eligibility mark. Requests include that profile's ID and travel through the workspace without EFS. A customer who is already on EFS follows a separate procedure, which moves their traffic off EFS.